`close()` can be overridden in a browser toolset driver for the Anthropic TypeScript SDK (a subclass of the beta `BetaAbstractBrowserToolset20260801`) so that the driver also shuts down its own backend. The override should await `super.close()` as its first step, since the base class's method waits for calls in flight. Closing the backend, the developer's connection to the browser, comes second.

```ts
override async close() {
  await super.close(); // first: it waits for calls in flight
  await this.backend.close();
}
```